Governance questions about Claude Code come up early in large organizations, especially those in regulated industries, according to Anthropic's May 14, 2026 article "How Claude Code works in large codebases." Anthropic gives three examples: who controls which skills and plugins are available, how to prevent thousands of engineers from independently rebuilding the same thing, and how to make sure AI-generated code goes through the same review process as human-generated code. Skills are packaged instructions for specific task types, and plugins bundle skills, hooks and MCP configs.